**Q: Pricing for a nonprofit in a low-income country?**

Verified nonprofits in low- and middle-income countries can get a discount of about 90% from Anthropic, which brings a standard Claude Team seat to $3 per user per month. Anthropic launched this discount in September 2026, during the United Nations General Assembly. Two conditions apply: the organization must be a verified nonprofit, and it must be in a low- or middle-income country. The $3 figure refers to standard Team seats. When Claude for Nonprofits first launched the previous December, its discounts went up to 75%.